Before approving a new dependency for a community theater's volunteer-scheduling site, the lead developer wants two things: the exact package name to install, and somewhere to read the code. A colleague plans to use Claude from PHP to draft the weekly shift emails and has only written "Anthropic's library" in the pull request.

The Anthropic PHP SDK is published on Packagist under the name `anthropic-ai/sdk`. Its code lives on GitHub in the repository `anthropics/anthropic-sdk-php`. The two names differ, and Composer takes the Packagist one:

```bash
composer require "anthropic-ai/sdk" "guzzlehttp/guzzle:^7"
```

Guzzle, the second package in that command, is the recommended HTTP client because the SDK configures it for streaming with no additional setup. PHP 8.1.0 or higher is required. The lead can check the listing at https://packagist.org/packages/anthropic-ai/sdk and read the code at https://github.com/anthropics/anthropic-sdk-php.